**Q: I took always-on thinking to be a Mythos quirk. Do Opus, Sonnet and Haiku behave differently?**

Always-on thinking isn't unique to Claude Mythos 5. Four models in Anthropic's comparison carry the label "Adaptive (always on)": Claude Mythos 5, Claude Fable 5.2, Claude Opus 5.6 and Claude Sonnet 5.6. Adaptive thinking means the model decides how much to think, steered by the effort parameter. The odd one out is Claude Haiku 5.5, which is listed simply as "Adaptive", without the "always on" label. Moving from Claude Mythos 5 to Opus 5.6 or Sonnet 5.6 therefore keeps thinking always on, although the default effort on the Claude API goes from `high` to `medium`.